**Two uses for a `@beta_tool` function**

A function decorated with `@beta_tool` in the Anthropic Python SDK can be used in either of two ways. The first passes it in the `tools` list of `client.beta.messages.create()`, where the developer implements calling the tool. The second gives it to the tool runner, `client.beta.messages.tool_runner()`, which calls the tool automatically. This example takes the first path, with `get_weather` as the decorated function:

```python
message = client.beta.messages.create(
    tools=[get_weather],
    max_tokens=1024,
    model="claude-sonnet-5-6",
    messages=[{"role": "user", "content": "What is 2 + 2?"}],
)
```